**Q: Our .NET codebase is already written against `IChatClient` from Microsoft.Extensions.AI. Would adding Claude mean giving up that abstraction, or losing function calling?**

It means neither. The official Anthropic C# SDK for the Claude API supports integration with the Microsoft.Extensions.AI `IChatClient` interface, so Claude can be used through the abstraction your code already targets. That integration includes function invocation, which covers the function calling you're asking about. It sits alongside the SDK's own tool use support, which goes through the Messages API and includes a beta `BetaToolRunner` for automatic tool execution loops. A project built on Microsoft.Extensions.AI can therefore stay with `IChatClient`.